**Finding a plasmid without leaving the conversation**

A graduate student in a molecular biology lab is planning an experiment with Claude and wants to know whether another lab has already made the plasmid she needs. She would like to look through a repository's holdings from the place where she is already working.

The Addgene plugin, listed in the Claude marketplace, is made for this kind of search. It lets a user connect an Addgene account to Claude in order to search Addgene's catalog for plasmids and viral preps. The listing summarizes its purpose in one line: "Search Addgene's catalog of plasmids and viral preps".

To use it, the student opens the listing at https://claude.com/marketplace/plugins/addgene, selects "Add to Claude", and connects her Addgene account. The search covers two kinds of item in the catalog, plasmids and viral preps.